A developer writing a recipe-planning service in Go has built his own loop to execute pantry and price lookups for a Claude agent. The loop has grown special cases for dropped connections, failed sends and requests that no longer need an answer.

For Claude Managed Agents, the SDK's session tool runner can replace much of this. It is available in Python, TypeScript and Go, and it runs custom tool calls, the calls that your application executes. The runner skips denied and closed calls, serves subagents, reconnects, and retries its sends.

He should give it every custom tool that this client answers. His own event loop still allows or denies each call marked `ask`. For a client that real users depend on, the runner fits when no call needs approval, as with these lookups. A tool that was running when the process died runs again, so tools should be safe to repeat.